**Q: We're on Claude for Work, Team plan. Do our chats end up training Claude?**

No, not by default. For its commercial offerings, which include the Anthropic API, the Console, and Claude for Work (Team and Enterprise plans), Anthropic does not train its models on your chats or coding sessions unless you choose to participate in its Development Partner Program. Joining that program is your decision.

There is a separate path to keep in mind. Material that you explicitly report to Anthropic, such as through thumbs up/down feedback, or that you otherwise explicitly opt in to training, may be used to train Anthropic's models. Ordinary use of Claude for Work, without program participation, reporting or an opt-in, leaves your conversations out of training.